A laundromat franchise's outage runbook has a friendly first step: while the screening server is down and Claude has stopped calling it, update the text staff see on refusals. Its last step says to wait for things to heal. Last week they never healed.

The first step is the cause. In Inference hooks, available only to Claude Enterprise organizations, a circuit breaker trips after sustained failures of the AI security server, and Anthropic then runs background checks that can reset it automatically. Those checks run only while the settings match what they were at the trip. Changing any Inference hooks setting afterward ends them, and rotating the signing secret counts as a change.

The runbook needs one of two endings. Either touch no settings during a trip, or finish manually: fix the server, then have an Owner or Primary owner turn **Enforce verdicts** back on.